**I'm new to running self-hosted Claude Managed Agents. After we moved to 0.20.0, I can't create a session for an agent that has subagents. The agent and one subagent each have their own skill, and both skills are called the same thing. Is that related?**

Yes, it is. Release 0.20.0 requires skill names to be unique across an agent and its subagents. When two different skills in that group share the same `name`, the session can't be created, even though the same request can work on 0.18.0.

You have two fixes: drop one of the two skills, or give one of them a new name. If you have other deployments still waiting for the upgrade, look for these collisions before their maintenance window.